Haruka runs a two-person translation studio in Osaka and pays for Claude every month. While filing receipts, she notices that her recent invoices carry an extra tax line that her older ones lacked, and she wonders whether it is a billing error.

The extra line is Japan's consumption tax, abbreviated JCT. Effective April 1, 2026, Anthropic levies this tax separately, at a rate of 10%, on the services that it provides to Japanese customers. It does so in accordance with Japanese consumption tax law. For a Japanese customer such as Haruka, a separate 10% JCT charge on Anthropic services from that date is expected. If she is unsure how to treat the charge in her books, her company's tax officer or accountant is the person to ask.